Writing to a new path is how a Claude Managed Agents agent (beta) works with a modified version of a mounted file. Files mounted in the session sandbox are read-only copies, so edits cannot go into them. The agent reads the mounted file and saves its changed version somewhere else within the sandbox. It might read `/mnt/session/uploads/data.csv`, for instance, and write the cleaned rows to `/mnt/session/outputs/cleaned.csv`.